`computer_20251124` is a computer use tool type that Claude Fable 5 accepts with its beta header. On Claude Fable 5.2, a `tools` entry of that type returns a 400 error on every platform except Amazon Bedrock. When migrating from Claude Fable 5 to Claude Fable 5.2, declare the computer use toolset, `computer_toolset_20260801`, in its place.